**The source check behind `pluginSuggestionMarketplaces`**

Listing a marketplace in `pluginSuggestionMarketplaces`, the Claude Code managed setting that allowlists marketplaces for plugin suggestions, doesn't guarantee suggestions on every machine. None appear where the marketplace isn't registered. None appear either where the allowlisted name is registered from a different source than the declared one. This check exists so that an unrelated source can't adopt an allowlisted name and have its plugins suggested throughout the organization.